**The Single sign-on card and the old identity provider application**

The **Single sign-on** card on the Identity and access page of Claude for Government shows a **Redirect URI / ACS URL**. Administrators should check it before deleting the Claude for Government Web application from their identity provider. If that URL appears in the old application, Claude for Government signs people in through it. Deleting the application then stops single sign-on for everyone, and removing users from it can stop single sign-on for those users.